The Fulfil connector for Claude, which links Claude to the e-commerce ERP Fulfil, provides 15 tools. Its Claude marketplace listing names them in alphabetical order: `discover_tables`, `execute_report`, `fetch`, `get_model_jsonrpc_api_docs`, `get_model_rest_api_docs`, `get_model_schema`, `get_report_page`, `get_report_schema`, `get_table_schema`, `list_models`, `list_reports`, `query_data_warehouse`, `rpc`, `search` and `search_fulfil_docs`.